**Q: How do I stop an `ant` list command after a fixed number of results? And do I have to loop over pages myself?**

No loop is needed: list endpoints in the Anthropic CLI (`ant`) auto-paginate, meaning that the CLI requests the following pages from the Claude API for you. To cap the total number of results, pass `--max-items N`:

```sh
ant models list --max-items 25
```

Don't reach for `--limit` to do this job. That flag only sets the server page size, which is how many items come back in each page, and it puts no ceiling on the total. A command with `--limit` alone keeps paginating, so `--max-items` is the flag that bounds your output.